**Who can open a link to a Claude plugin**

The audience for a plugin link on a Claude Team or Enterprise plan depends on whether the whole organization already has a published copy available. If it does, the link points to that copy and works for any member of the organization. Otherwise the link leads to the plugin's own page and opens only for people the plugin has been shared with. In both cases the link comes from **Copy link** in the plugin's share dialog.